A colleague on the cloud team has just sent over the ARN of a new AWS KMS key, and the Organization Admin for a résumé-feedback service needs to tell Claude Platform about it.

She registers it as a customer-managed encryption key (CMEK) in the Claude Console, on the Data retention page:

1. Under **Encryption keys**, click **Add key**.
2. Enter a **Display name**, select **AWS KMS**, and click **Continue**.
3. Confirm that the key policy contains the **Organization ID for the key policy** shown in the dialog box.
4. Paste the ARN into **KMS key ARN** and click **Add**.

Adding is only the first stage on Claude Platform. She still has to click **Verify** next to the key and then attach it to a workspace, a step that can't be undone.